**Checking whether an AI regime really reaches a company**

Jurisdictional nexus, threshold and system category are the three things to research before an AI regulatory regime counts as in scope for a company, according to one of Anthropic's legal plugins. Its reasoning is that businesses frequently hear they "should probably care" about some regime, so applicability has to be researched and never presumed for any particular one. The rule appears among the failure modes that Claude is warned against in the `cold-start-interview` skill, which onboards teams to the AI Governance plugin (`ai-governance-legal`) in the claude-for-legal GitHub repository.